**HTTP 400 when retrieving a skill**

A request for a single skill in the Claude API can fail with HTTP status 400 and a specific code in the body. Two such codes are listed for this operation, and since they share the same status, the code itself tells them apart. The operation is Get Skill (`GET /v1/skills/{skill_id}`), and the codes are `organization_on_hold` and `claude_code_key_creator_not_member`. The general HTTP errors that apply to every method remain possible as well.